To test an alarm, an intern on a crossword-hint app switched off an AWS KMS key and forgot to switch it back. That key encrypts the Amazon S3 bucket the app's workspace uses as customer-owned storage for Enterprise Frontier Safeguards (EFS), a beta feature of Claude Platform.

With the key off, both writes to the bucket and reads from it begin failing. Because the key was only disabled, the repair is short: enable it again.

The team then adds a rule to its runbook. As long as the bucket is kept, its KMS key stays enabled and nobody schedules its deletion; either action breaks reads and writes until the key is restored. A scheduled deletion needs more work than a disabled key: cancel it within the chosen 7-to-30-day waiting period, then enable the key.